**Leading indicator for capturing intent**

The leading indicator for capturing intent in Anthropic's AI-native SDLC playbook is the time from first conversation to a committed `intent.md`, the Markdown proto-spec that starts development. It is read from Git history on the intent home, the shared location for these files, which records author and timestamp. The expectation is that it falls from a multi-week elicitation and refinement cycle to hours.